The Claude Desktop configuration changelog is a record of managed configuration keys, grouped by the Claude Desktop release in which each key first shipped. Every new key is given in two forms. The MDM (mobile device management) key name is used for plist or registry deployment, and the equivalent JSON shape is used for local-file or bootstrap remote configuration. The two spellings are not always the same. For example, the MDM key `inferenceTokenWindowPeriod`, added in v20.24353.0 (2027-01-05), is written this way in JSON:

```json
{
  "tokenLimits": {
    "windowPeriod": "<hours|monthly>"
  }
}
```